# Briefing: How the Common Room Watchlist Skill Limits Its Queries

**One query per kind of change.** The watchlist skill in the Common Room plugin instructs Claude to run a single commonroom_list_objects query for each type of change, limited to the window and covering the entire watchlist through `groupSegmentId`, `memberSegmentId` or domains in `companyWebsite`. Field names come from commonroom_get_catalog and are never guessed.

**A lead score sets the order.** In Step 0 the skill fetches the `Me` object and defines the watchlist as accounts, champions or both. Accounts are "My Segments" or those the seller owns by default, or else a segment or domain list the seller names. The scores are listed with objectType LeadScore; if the seller's score isn't obvious, Claude asks once and reuses it. The score matters because Organization can't sort by date, and without one the skill says that the rows aren't ranked.

**Fifty rows at most.** Each query includes `"recordCount"` for the total and fetches up to the top 50 rows. If more match, the skill gives the number left out and offers a narrower watchlist: one segment, or only the seller's own accounts.

**Heavy properties are avoided.** Hiring is found through Organizations with a nested `"JobOpening"` group (`jobOpeningFirstSeen` in the window), and news through a nested `"NewsItem"` group (`newsPublishedAt` in the window). The skill does not request `recentJobOpenings`, which carries full job descriptions, nor `recentNews` across many accounts, at about 5KB per account.

**Detail for the top 10 only.** These accounts get a JobOpening or NewsItem query with `organizationId` `eq` the account, limit 5, sorted descending by `firstSeenAt` or `publishedAt`. The remaining matches are named as "hiring in the window" or "in the news in the window", with a count of those not read in detail. No other per-account queries are allowed.